Every click in a Claude computer use integration will be off by a consistent amount if the harness forgets to convert coordinates, or if `display_width_px` / `display_height_px` do not match the image that was sent. After a screenshot is resized, Claude 4.6 family models and Opus 4.7 return coordinates in the declared display resolution, so each axis must be multiplied by the ratio of screen size to display size before the click is executed.

```python
scale_x = screen_w / display_w
scale_y = screen_h / display_h

screen_x = int(api_returned_x * scale_x)
screen_y = int(api_returned_y * scale_y)
```

Here `screen_w` and `screen_h` describe the real screen, while `display_w` and `display_h` describe the resized screenshot. Anthropic calls this coordinate scaling in "Best practices for computer and browser use with Claude" (May 13, 2026).